An application reaching Claude through AWS may need real-time responses, high-throughput jobs, files reused across requests, or lower latency and cost on repeated prompts. Claude Platform on AWS covers these with SSE streaming, batch processing, the Files API and prompt caching (automatic caching plus 5-minute and 1-hour TTLs). Every tool use capability is present, and the code execution tool runs in a sandbox that Anthropic manages. First-party Claude API parameters carry over for adaptive thinking, effort and, where the model supports it, extended thinking.